For creating and managing Bitly short links from inside Claude, the relevant tool names are these:

- `create_short_link`
- `get_short_link_details`
- `update_short_link`
- `delete_short_link`
- `expand`
- `custom_backhalf`

The first four names begin with the verbs create, get, update and delete, while the last two follow no such pattern. This set of short-link tools belongs to the Bitly plugin, which is listed in the Claude marketplace.